# Briefing: when "looks fine" is not a finding

**Subject.** `references/checklists.md`, a reference for the `incident-investigate` skill in the claude-tag-oncall plugin, published in Anthropic's claude-tag-plugins repository on GitHub. Whenever a number surprises Claude, it is meant to run through the relevant list, "Is it real?" or "Common measurement traps", before that number goes out as a finding. Several entries cover results that reassure without justification.

**A quiet feed.** The timestamp of the newest data point comes first. If the feed has stalled, that is reported as a finding and never as "looks fine". The checklist defers to the skill's "Digging deeper" rule, "Confirm evidence is current before citing it".

**A steady mean.** Average latency hardly shifts when 2% of requests take 30 s. The figures to read are p99, max, and the number of requests beyond an absolute bound, for example over 5 s.

**A healthy availability ratio.** Many such ratios count 5xx responses only. They cannot see timeouts that a proxy surfaces as 499/504, 4xx responses from auth or quota failures, or requests that never arrived. The investigator asks what the numerator and denominator literally count.

**A passing re-run.** When repeating the failed step made it succeed and nothing else changed, the underlying race or dependency blip remains. The issue stays open, reported as unresolved with the retry noted.

**A named culprit.** Blaming a change explains how trouble began. Under the "Digging deeper" rule "A blame verdict names what started it, not what is happening now", Claude confirms the symptom is still present before presenting the change as the live cause.